The Claude for Google Workspace sidebar, available in beta in Google Docs, Sheets, and Slides, must stay open until Claude finishes a task. Claude does not keep working if you close the sidebar or the browser tab that holds the file; closing the sidebar stops the current task. You can switch to other browser tabs while Claude works.